The code is finished, and Tomás, who handles marketing for a two-person startup, has to prepare the public page where customers will find their Zoom app. He wants to know what to check before anyone presses submit. The pre-submission checklist in the Zoom plugin's Marketplace Publishing & ISV Guide covers these listing items for Zoom App Marketplace review:

- All required scopes (the permissions the app requests) have descriptions.
- The privacy policy URL is valid and accessible.
- The terms of service URL is valid.
- A support email or URL is configured.
- The app description is clear and accurate.
- Screenshots show actual app functionality.

Tomás can open each link to confirm it works and take the screenshots from the running app. The guide names privacy policy issues and non-functional features among common rejection reasons, so these items bear on approval.